**We replay Claude Sonnet 5.5 conversations through a second, unrelated account, and the reasoning disappears. I thought setting `prefix_mismatch_behavior` to `"error"` would catch that.**

It won't. Claude Sonnet 5.5's `thinking` blocks stay with the account that produced them, or with an account linked to it. When any other account sends one, the block is dropped before the model sees it, and the request succeeds. Blocks from earlier models are not affected by this rule. The `prefix_mismatch_behavior` setting controls what happens when the conversation history has been edited, and your case is routing between accounts, so the setting has no effect. To keep the reasoning, send the conversation from the producing account or a linked one.